**Triage flow for a failed preserved-thinking self-test**

Use this flow when `drop_block_probe.py --self-test`, the Python check for preserved thinking on the Claude API, does not pass. Preserved thinking (Claude Fable 5.1, Claude Fable 5.2, Claude Haiku 5.5 and other listed models) invalidates a `thinking` block when anything sent before it has changed. The self-test replays one block twice: once with honest history, once with the first user message edited. Either failure below halts measurement.

**Start: did the honest replay report a drop?**
- Yes. History is already being modified somewhere in the probe's path. Stop and locate that component.
- No. Continue.

**Did the edited replay report a drop?**
- Yes. The mechanism is wired.
- No. The probe prints `NOT WIRED` and returns exit code 1. The check is not running for this request, so go through the causes in turn.

**Causes of `NOT WIRED`**
1. *Model id.* Confirm that the value given to `--model` is correct and names a model with preserved thinking.
2. *Platform.* The platform may not offer the controls, which are in beta.
3. *Header.* The beta header may be missing from the request that arrives.
4. *Field.* The field name may be misspelled.
5. *Intermediary.* A gateway or proxy between the harness and the API may be discarding the `anthropic-beta` header or the `block_binding` field.

The fifth cause is visible only when the self-test takes the same route as production requests. A pass obtained on a direct connection says nothing about traffic that goes through a proxy, so repeat the test on the production route, with a test key.

Whichever branch applied, save both replay responses for the report.